`user-added`, `user-removed` and `user-updated` are the three participant events that the Zoom plugin's event-handling guide lists for the Zoom Video SDK for Web. The first fires when a new participant joins, the second when a participant leaves, and the third when a participant's properties change. In the guide's examples, each handler loops over an array of participants.

```javascript
client.on('user-added', (payload) => {
  payload.forEach(user => console.log('Joined:', user.displayName));
});
client.on('user-removed', (payload) => {
  payload.forEach(user => console.log('Left:', user.displayName));
});
client.on('user-updated', (payload) => {
  payload.forEach(user => console.log('Updated:', user));
});
```